Priya is building a Windows dance-coaching app and wants to apply her own visual effects to each student's video. For that she needs the actual frames in her code.

In the Zoom Video SDK for Windows, the interface for this is `IZoomVideoSDKRawDataPipe`, which delivers raw YUV420 frames for custom processing. The Windows API reference in the Zoom plugin, a partner-built plugin in anthropics/knowledge-work-plugins, lists three methods. `subscribe(resolution, delegate)` starts the flow of frames to her delegate, the object that receives them. `unSubscribe(delegate)` stops it. Both return `ZoomVideoSDKErrors`. `getVideoStatus()` returns a `ZoomVideoSDKVideoStatus`, which tells her whether the video is on. She gets the pipe from a participant's `GetVideoPipe()`.

```cpp
IZoomVideoSDKRawDataPipe* pipe = user->GetVideoPipe();
if (pipe) {
    ZoomVideoSDKVideoStatus status = pipe->getVideoStatus();
    if (status.isOn) {
        pipe->subscribe(resolution, delegate);
    }
}
// When frames are no longer needed:
pipe->unSubscribe(delegate);
```